**Q: We'd like to build on Claude Managed Agents. Can it run under HIPAA readiness or our legacy zero data retention deal?**

HIPAA readiness: no. No feature in Claude Managed Agents is eligible for it, and an organization with HIPAA readiness enabled must not send protected health information (PHI) through features that aren't eligible.

Legacy ZDR (legacy zero data retention): only in one case, which is self-hosted Managed Agents. Any other use of Managed Agents is ineligible. The self-hosted exception applies to Legacy ZDR alone, so self-hosting doesn't make Managed Agents eligible for HIPAA readiness. In Anthropic's feature eligibility tables, the Claude Managed Agents row under Managed Agents features has the entry to consult.